**Do attachments reach my hook endpoint as bytes I can parse myself?**

Not in prompt frames. With Inference hooks (Claude Enterprise), the prompt frame is the payload your AI security server receives for a prompt check. It can hold an attachment's metadata and its extracted text, but never raw file bytes or raw image bytes.

Two consequences follow. Prompt checks don't inspect image-only content, so a screenshot of a document goes uninspected. And for documents, the transcript might contain only the parts that Claude reads as text. A whole file appears only in a file frame, part of the beta file checks, and only when an Owner turns on **Send file content**.